**SEP-3392 and extension opt-in**

SEP-3392, the Model Context Protocol (MCP) Extension Lifecycle proposal created 2026-09-25, keeps extensions disabled by default at every stage. Using one requires explicit opt-in whether it is Experimental, Beta or Stable, so reaching a more mature stage does not switch an extension on. SDKs also keep the autonomy that SEP-2133, the earlier proposal on extensions, gives them.